**We've tested sign-in and are ready to launch, but our Claude Console organization has its default workspace in the EU. Do the normal publishing steps for Sign in with Claude work for us?**

They don't. With an EU default workspace, the Claude Console can't send a Sign in with Claude app for review. The limit also applies after launch, since the Console can't send a change to the app for review either.

Contact Anthropic support instead, at https://support.claude.com/en/articles/9015913-how-to-get-support, for both the first submission and later changes. Moving to a different workspace isn't a way around it, because the Console sends reviews only from the organization's default workspace. Sign in with Claude is a beta service, so behavior can change.